**Q: My manager wants everything on Claude Opus 5.6 by quarter's end. One batch job on Claude Opus 4.8 writes roughly 250,000 tokens in a single turn. Can it move too?**

A: Leave that job on Claude Opus 4.8. There, the `output-300k-2026-03-24` beta header raises the batch `max_tokens` cap to 300,000. Claude Opus 5.6 returns an error for a batch request with `max_tokens` above 128,000, and sending the header doesn't change that.

The same advice covers workloads on Claude Opus 5.5, 5, 4.7 or 4.6, and on Claude Sonnet 5.5 or 5: if one needs more than 128,000 output tokens in a single turn, keep it on the model it uses today. Batch jobs that request 128,000 tokens or fewer aren't blocked by this limit.